**Q: Our agent can issue payments through a custom tool. Anything to prepare before enabling async tools in Claude Managed Agents, or is it just a flag?**

It's more than a flag. With async tools (beta), the agent keeps working while calls run, and your client has to answer each tool call that waits on it when that call's event arrives. A call waits on you while it needs a confirmation or a result from your application. An existing client might need an update to respond that way.

Work through safe use of async tools before you build. That step matters most when a tool takes a risky action, and a payment is one, as is a deploy.